A handler that displays `content[0]` may show something other than the reply once an MCP connector integration adopts the `mcp-client-2026-09-15` beta, available on the Claude API and Claude Models on Google Cloud (Anthropic managed). If the API fetched tool lists from two servers for that response, the first two blocks are listings, one per server. The handler should skip them when reading, yet leave them in the assistant message that goes back in the next request. These leading blocks have the type `mcp_tool_listing`.